Support for life sciences "from discovery through development and delivery" is the scope that one maker of Claude-powered AI agents envisions for itself. The intended form is "a deeply embedded layer of intelligence," one that also "evolves alongside the science itself." The company is Bluenote, whose agents handle work such as regulatory workflows and technical documentation. The words belong to its CEO and Founder, Fatima Sabar, who introduced them with "We envision" when she was quoted in Anthropic's customer case study of Bluenote.